Having edited some tool code, a QA engineer wants to confirm that the merchant agent's tools still behave before anyone reviews the change. The merchant-mcp-server in Anthropic's anthropics/commerce-agents repository, the MCP server that a hosted merchant agent on Managed Agents calls, comes with tests for this. He runs them with:

```bash
pytest merchant-agent/managed-agents/merchant-mcp-server/tests
```

The suite connects over an in-memory MCP session and exercises the server's tool table. That table covers the read tools such as `get_listing` and `query_metrics`, the staged writes such as `stage_price_update` and `stage_promotion`, and the remaining writes `discard_change`, `save_memory` and `apply_change`.